**A change alert fires on a September conversation**

A veterinary supplier's sync job raises a warning whenever a stored Claude record differs from a fresh copy. It flags a conversation from September 2026 whose app label changed from `office_agents` to `office_agents/google_docs` overnight.

Nothing is corrupted. On Compliance API local sessions (Claude Enterprise only), `product_surface` comes from the session's most recent activity and can change over time. The API started recording `office_agents/google_docs`, `office_agents/google_sheets`, and `office_agents/google_slides` on October 5, 2026. A Google add-in session whose most recent activity occurred on or before that date can show plain `office_agents`. When the user works in that session again, it switches to the matching Google value, which is what happened here.

The job should overwrite `product_surface` on each sync, match records on `id`, and drop the field from its warnings.